**Q: I'm on a Windows laptop with an Arm chip. I heard `claude --desktop` works on these now. True?**

Yes. Claude Code 2.1.334 added support for Windows computers with Arm processors in both forms of the feature: the `/desktop` slash command, typed inside a session, and the `--desktop` flag, passed when you run Claude Code from the shell:

```powershell
claude --desktop
```

You need version 2.1.334 or later for either one on a Windows Arm machine. The next release, Claude Code 2.1.335, added the same pair, `/desktop` and `claude --desktop`, on Linux desktops.